A developer at a podcast-transcription company finds that a Claude API key was pasted into a shared script that left the team. All legitimate traffic comes from a handful of servers and one office network, and he wants a stray key to be of little use from anywhere else.

An IP allowlist does this. It is in beta since November 5, 2026, and is set up for the organization in the Claude Console. Requests to covered services are refused when they come from an address that is not on the list, which limits where a leaked API key can be used.

Entries can be IPv4 or IPv6, given as single addresses or as CIDR ranges (a notation for a block of addresses), with up to 1,000 per organization. He would list the servers and the office range. The refusal applies to covered services, so he should confirm that those he uses are covered.